**Q: OK, I asked Claude for a plan before starting my valuation, and now it's sitting in front of me. What am I supposed to be looking for?**

Use the review of a financial analysis plan for four things:

1. Look at the data sources Claude intends to use.
2. Verify that the key assumptions are reasonable.
3. Identify any components that are missing.
4. Adjust the approach where it needs changing.

Do all of this before telling Claude to proceed, while no time has yet gone into detailed calculations. The timing is the point of the exercise: this preliminary review often catches issues that would be costly to fix once the analysis is complete.